The job scheduler at a subtitle-generation service has its throughput ceilings typed into a config file, and nobody is sure that they still match reality. The developer wants to fetch the real numbers and also cap the experimental workspace.

The Rate Limits API covers both goals. It reads the rate limits configured for an organization and for its workspaces, and it can set rate limits on a workspace.

Where the service runs changes what is callable. On Claude Models on Google Cloud (Anthropic managed), the Rate Limits API endpoints on offer are the two that read limits:

```
GET /v1/organizations/rate_limits
GET /v1/organizations/workspaces/{workspace_id}/rate_limits
```

On that platform the scheduler can replace its typed-in values, using the organization-level base URL and the platform's credentials, but setting a workspace limit is not among the listed endpoints.